**`CLAUDE_CODE_TMPDIR` full-path warning**

`CLAUDE_CODE_TMPDIR` became the subject of a new warning in Claude Code 2.1.359, dated January 5, 2027. The warning appears when its value isn't a full path. The same check covers the system temp folder, so either one can trigger it. The release notes gave an unexpanded `~/tmp` as an example, where the tilde was never replaced with the home directory's actual path.